**Worked example: adding an AWS account to an existing user profile setup**

A company serves end customers with Claude on Amazon Bedrock and attributes requests with user profiles, each of which stands for one end customer. Its profiles live in an organization on the Claude API. It now wants a further AWS account to send user profile IDs, so that account must be linked to the same organization.

**Step 1: the link is refused.** An engineer tries to link the account in the Verification Portal and fails. It turns out that a colleague had earlier linked the account to a separate organization the company keeps for its own usage. The portal won't link an account that another organization already holds, and the same is true of Google Cloud projects used with Claude Models on Google Cloud (Google managed).

**Step 2: moving the link.** Nobody at the company can remove the old link themselves. The engineer asks the Anthropic account team to move the account to the organization that creates the profiles.

**Step 3: planning for more accounts.** More accounts are expected later. Because the Verification Portal permits only a limited number of linked accounts or projects, the engineer notes that going beyond that number also means contacting the account team.

**Step 4: handling errors once traffic starts.** The new account places each ID in the request body. The engineer prepares for two outcomes. On requests that can carry a user profile ID, Amazon Bedrock returns a `400` if the ID is malformed. Separately, a request may be refused when the profile has an open restriction or ban, behavior that Amazon Bedrock shares with Claude Models on Google Cloud (Google managed).